**Q: Which key and scope for listing Claude Academy enrollments?**

Use an Admin API key that carries the `read:academy` scope. That is the accepted credential for the Claude API's beta List Academy Enrollments endpoint, `GET /v1/organizations/academy/enrollments`, which reports each member's progress in Claude Academy courses. Send the key as a bearer token:

```bash
curl https://api.anthropic.com/v1/organizations/academy/enrollments \
    -H 'anthropic-version: 2026-10-21' \
    -H "Authorization: Bearer $ANTHROPIC_API_KEY"
```

Here `$ANTHROPIC_API_KEY` must hold the Admin API key with `read:academy`. The key is not the only requirement, because the endpoint serves Claude Enterprise organizations only. Claude Platform (Claude Console) organizations and organizations with HIPAA readiness enabled cannot use it.